**Plugin Command Patterns in the plugin-dev command-development skill**

The plugin-features reference of the command-development skill in Anthropic's plugin-dev plugin describes five patterns for commands bundled in Claude Code plugins. In its order, they are configuration-based commands, template-based generation, multi-script workflow, environment-aware commands and plugin data management. Each pattern comes with an example command file that uses `${CLAUDE_PLUGIN_ROOT}`, the variable for the plugin directory's absolute path, and a "When to use" line.